After an esports tournament, a recap service sends one helper agent to each match. The lead agent then sits idle until every helper has reported, although it could already be assembling standings. When one helper analyzed the wrong bracket, the error surfaced only at the end.

The lead agent is an orchestrator and the helpers are subagents. For orchestrators built on Claude Fable 5, asynchronous communication is preferred over blocking until each subagent returns. The developer restructures the harness so the orchestrator isn't held up, then adds a matching prompt:

```text
Delegate independent subtasks to subagents and keep working while they run. Intervene if a subagent goes off track or is missing relevant context.
```

The match analyses are independent, so they suit delegation. Under this prompt, Claude Fable 5 builds the standings in the meantime and steps in when a subagent drifts to the wrong bracket or lacks the roster.